Each customer of Mei's product has a different workspace name, so she wrote her Claude plugin's MCP server entry with a placeholder for users to fill in. Developers reported success. Operations staff reported that the server never appeared and that nobody asked them for anything.

The placeholder is a `${user_config.*}` reference, and the three Claude surfaces treat it differently:

- Claude Code loads the server and prompts the user for the values.
- Cowork, which is tasks in the desktop app, doesn't prompt for values, and it ignores the server when a referenced option has no default.
- Chat ignores the server when the URL contains the reference.

For Cowork users, Mei should give every referenced option a default. For chat users, the reference has to stay out of the URL.